Claude Sonnet 4.6 was released on February 17, 2026, and Anthropic now classes it as a legacy model. Its model ID on the Claude API is `claude-sonnet-4-6`, and developers can still call it. The current Sonnet model is Claude Sonnet 5.6, and Anthropic suggests considering a move to that newer model. A migration guide describes what changes when an application goes from Claude Sonnet 4.6 to Claude Sonnet 5.6.